**Two paths for an AWS KMS key: Claude Platform and Claude Enterprise**

Customer-managed encryption keys (CMEK) let an organization protect its Claude data with a key that it holds in its own cloud account. Creating the key in AWS KMS is only the first half of the setup. The second half happens in Claude, and it differs by product.

On Claude Platform, the unit of protection is the workspace. An administrator performs three actions in order: add the key, verify it, and attach it to a workspace. These actions are available in the Claude Console, and a team that prefers automation can script them with the Admin API instead.

Claude Enterprise has a broader scope. CMEK there covers the entire organization, and the organization can add only one key. The act of adding that key turns off or changes some features for every user, so a team that wants to try CMEK first should do so in a separate organization.

Both products share a point of no return, though it comes at a different moment. On Claude Platform, attaching the key is permanent: the key can't be removed from the workspace or swapped for another one. On Claude Enterprise, adding the key is the permanent action, and the key can be neither removed from the organization nor replaced.

The consequence of losing the key is also common to both. If the AWS KMS key is deleted, Anthropic can't recover the data that the key protects.